Cleaning up a Claude API integration written before February 2026 can include removing opt-in headers that some tool features stopped needing. The memory tool, tool use examples, the web fetch tool, and the code execution tool lost the requirement on February 17, 2026, when web search was also available without it. Fine-grained tool streaming had lost it on February 5, 2026, on any model or platform. The item that became unnecessary in each case was the beta header.